A freelancer writing a meeting tool for a tutoring business wants sign-in to give up after a fixed time instead of hanging, while still hearing back when it succeeds.

The Windows message loop guide in the partner-built Zoom plugin (Anthropic's knowledge-work-plugins repository) recommends a non-blocking `PeekMessage()` pattern when code must check conditions or implement timeouts. The Zoom Windows SDK delivers callbacks only when Windows messages are processed, so each pass drains the queue, checks the clock, and sleeps 100 milliseconds to avoid CPU spinning. The guide's example returns false after 30 seconds:

```cpp
bool WaitForAuthentication() {
    auto startTime = std::chrono::steady_clock::now();

    while (!g_authenticated && !g_exit) {
        MSG msg;
        while (PeekMessage(&msg, NULL, 0, 0, PM_REMOVE)) {
            TranslateMessage(&msg);
            DispatchMessage(&msg);
        }

        auto elapsed = std::chrono::duration_cast<std::chrono::seconds>(
            std::chrono::steady_clock::now() - startTime).count();
        if (elapsed >= 30) {
            return false; // Timeout
        }

        std::this_thread::sleep_for(std::chrono::milliseconds(100));
    }

    return g_authenticated;
}
```